A new hire at a budgeting-app company needs to run the Claude account login on her laptop. The OAuth app is already live, and it lists two obsolete return addresses. The team lead has put off both edits, worried that they would trigger an approval wait.

Both are safe on a live Sign in with Claude app (beta). A redirect URI is the address that the browser returns to after sign-in. Adding one on `localhost`, `127.0.0.1`, or `[::1]` starts no review and needs nothing on a proven domain, meaning a domain whose control you've shown with a DNS record. Removing or reordering redirect URIs follows the same rule.

The lead can add the local address and delete the stale ones in the Claude Console. One condition differs if the app is already under review: then any redirect URI change needs the homepage on a proven domain.